Can you stop activity recording on your own after your Claude Console organization gets Enterprise Frontier Safeguards (EFS)? You can't. On Claude Platform on AWS, getting access to this beta turns on recording for the organization, even though access alone doesn't enable EFS for any workspace. The recording comes from the Compliance API, and an organization that has EFS can't turn the Compliance API off by itself.